Capping each Workflow call leaves the session total unbounded, since the model can call that fan-out tool again. In Claude's Python orchestration mode example, one request can spawn many subagent conversations, which multiplies token usage. To protect your quota from a plan that runs away, a harness for real workloads typically counts every subagent started during the session and declines launches that would pass a hard ceiling. This safeguard is called budget enforcement.